**One tool call, one answer, then a follow-up from the user. What does Claude Haiku 4.5 actually work from?**

It works from the same five messages, minus both thinking blocks. Claude Haiku 4.5 by default keeps thinking only for the turn in progress, and the follow-up is a user message that isn't a tool result, so earlier thinking is stripped. You send:

```text
User:      What's the weather in Paris?
Assistant: [thinking 1] [tool_use]
User:      [tool_result, cache breakpoint]
Assistant: [thinking 2] [text]
User:      [text, cache breakpoint]
```

The Claude API processes:

```text
User:      What's the weather in Paris?
Assistant: [tool_use]
User:      [tool_result, cache breakpoint]
Assistant: [text]
User:      [text, cache breakpoint]
```

Both cache breakpoints stay where you put them, yet the prompt cache misses from `[thinking 1]`, the first block removed. Where they're still served, Claude Sonnet 4.5, Claude Opus 4.1, Claude Opus 4, and Claude Sonnet 4 process this request the same way.